Who can approve a Zoom app's Classic OAuth scope depends on the suffix at the end of the scope string. Only the account owner can grant multi-account access, which is marked `:master` (for example `user:master`). Someone with an admin role is needed for account-wide access, marked `:admin` (for example `meeting:write:admin`). Any user can approve a scope that has no suffix, like `meeting:read`, and such a scope reaches that user's own data alone. The Zoom plugin in Anthropic's knowledge-work-plugins repository calls these three tiers scope levels.